Registry access has to be in place before a Claude Enterprise MCP tunnel can pull the images that you built to trust a forward proxy. An install whose own files don't exist yet needs only a record of each image's repository and digest at this point. Otherwise, Docker Compose needs a registry sign-in on every host. Helm needs a check that the rendered chart shows your digests, plus a pull Secret that is created ahead of the deployment and listed under `imagePullSecrets`.